256 is the maximum number of tool entries in the configuration of one Claude Managed Agents agent. A single list holds all of them, whichever of three categories they fall into. Custom client-side tools are one category. MCP tools, declared as `mcp_toolset`, are another, and the pre-built Claude Agent tools, declared as `agent_toolset_20260401`, are the third. The list is passed to `agents.create()` as the optional `tools` field.